**`mime_type` and `size_bytes`**

`mime_type` and `size_bytes` both describe a file's preferred downloadable variant in the Claude Compliance API's Get file metadata response (`GET /v1/compliance/apps/chats/files/{claude_file_id}`). `mime_type` is a string such as `application/pdf`, and it may be null for files that have no downloadable content, such as code-interpreter outputs. `size_bytes` is a number giving the variant's size in bytes, or null when the size is not known.

```json
{
  "mime_type": "application/pdf",
  "size_bytes": 1048576
}
```